**We're planning how to protect a new project with patents and want to factor in what competitors have been doing. Which Patsnap IP Plugin skill fits?**

Use `ip-portfolio-analysis`. This skill in the Patsnap IP Plugin for Claude is designed for planning patent protection, either for a single project or for a whole company. It draws on two inputs: your own patent coverage and competitor activity. Both are considered across set dates and countries. From that combination, the skill makes recommendations, which include technical directions and patent groups. A study of just one company's strongest technology directions belongs to another skill in the plugin, `competitive-patent-analysis`.